**What does presentation-story-architecture take as input, and what comes out?**

The presentation-story-architecture skill belongs to the Presentations & Slides Design - Automations.app plugin in the Claude marketplace. Its listing names three kinds of starting material: authorized notes, research or a brief. From that material, the skill is described as building three things: a coherent slide narrative, a story arc and an action-oriented slide outline. All three outputs concern the storyline of the presentation, and story structure is the first area that the listing names for the plugin's 23 skills. Someone holding research findings who needs them arranged into a slide outline would be using presentation-story-architecture for its stated purpose.